**"Proceed only if the result says so" is fragile**

A design in which the agent issues a refund only after a tool result looks like permission depends on text that outsiders may have written. Results can include emails, tickets, or web pages that you don't control, and a script can pass that content to the agent. A risky step therefore needs something firmer than the agent's interpretation to stop it. In Claude Managed Agents (beta), when the agent calls tools from scripts through async tools, treat tool output as untrusted.